**Decision guide: matching a task to a DevRev plugin tool**

The DevRev plugin, found in the Claude marketplace on claude.com, connects Claude to a user's DevRev workspace so that it can search and update the company's enterprise knowledge graph and manage customer-product relationships. Its tools are the named operations Claude can call. The listing gives only their names, so the matches below follow from those names.

**Is the task to make a new record?** Two tools begin with "create": `create_issue` for an issue and `create_ticket` for a ticket. No create tool is listed for enhancements.

**Is the task to change an existing record?** Each of the three record types has an update tool. These are `update_issue`, `update_ticket` and `update_enhancement`.

**Is the task to retrieve a record?** The get tools for these types are `get_issue`, `get_ticket` and `get_enhancement`.

**Is the task to list records of one type?** Issues have `list_issues` and enhancements have `list_enhancements`. Tickets have no list tool among those shown.

Sorted by record type instead of by action, the same tools form three groups. Issue work is covered by four tools: `create_issue`, `update_issue`, `get_issue` and `list_issues`. Ticket work is covered by three, namely `create_ticket`, `update_ticket` and `get_ticket`. Enhancements also have three, which are `get_enhancement`, `update_enhancement` and `list_enhancements`. A request to open a new issue therefore has a tool named for it, whereas a request to open a new enhancement does not.